**Denying a permission request from a hook**

Denying a permission request from a Claude Code hook takes structured output: the hook returns JSON and expresses the denial in the `decision` object. A script that merely exits with code 2 hasn't delivered a verdict, because that exit code isn't interpreted as a decision for this event. The event in question is `PermissionRequest`, so a script copied from a `PreToolUse` hook that blocks with exit 2 needs rewriting.